Friday night, and the on-call engineer for a property-maintenance ticketing service has just put the previous release of self-hosted Claude Managed Agents back in place. The servers report healthy, and she is tempted to let tenant requests flow again immediately.

A rollback has a specific check that comes before client traffic. She first brings back whatever she shut down along the way: any port-forward, and any workers that she had stopped. Next she starts one session and asks the agent to run a command.

When that command executes, she can start the clients again. If it doesn't, or if one of the earlier rollback steps failed, the clients stay stopped and she troubleshoots the deployment before going any further.